**Q: I was watching traffic from an MCP client and saw `Mcp-Param-Region: =?base64?IHVzLXdlc3Qx?=`. It looked like a normal region name in the arguments, so why did it come out like that?**

That value had a leading space: it is `" us-west1"`. MCP SEP-2243 (created 2026-02-04) copies parameters marked `x-mcp-header` into `Mcp-Param-{Name}` headers over Streamable HTTP. A string with a leading or trailing space, a leading tab, a newline, a carriage return or non-ASCII characters is Base64-encoded inside the wrapper `=?base64?{value}?=`. Likewise, `"日本語"` becomes:

```
Mcp-Param-Text: =?base64?5pel5pys6Kqe?=
```

Base64 is an encoding, not encryption, so it provides no confidentiality. SEP-2243 is a Final, historical record; the current MCP specification has the authoritative rules.